When a fan asks for help only hours or minutes before an event starts, a slow reply could ruin a special occasion. Such deadlines set ticketing apart from traditional e-commerce, and traditional support models couldn't handle them, according to Anthropic's case study of StubHub. The requirement facing the ticket marketplace had two parts: much faster responses, and no loss of service quality on increasingly complex matters like ticket access, order tracking and last-minute policy questions. StubHub went on to build its support with Claude.